Is Claude on in a given Slack channel? If the channel stores nothing for that setting, it takes the answer from a higher level, and its record shows only this (trimmed):

```json
"settings": { "enabled": null }
```

That `null` signals inheritance and doesn't mean off. Confirming the real outcome takes a read of what applies in the channel. The reason is that `settings` is limited to values stored on the channel, while `sources` reports the level behind each stored value. Both are fields of the `slack_channel` object in the Claude Tag API (beta, Claude Enterprise only).